**Q: Do I just drop a Claude tool call whose parsed arguments are the wrong shape, or abort the loop?**

Neither. In a manual streaming loop with the Anthropic Python SDK, an input that parsed but failed your validation belongs to a completed `tool_use` block, so `block.id` is available to answer. Skip the execution and add an error `tool_result` that echoes the bad arguments under an `INVALID_JSON` key:

```python
args = block.input
if not (isinstance(args, dict) and isinstance(args.get("path"), str)
        and isinstance(args.get("contents"), str)):
    tool_results.append({
        "type": "tool_result",
        "tool_use_id": block.id,
        "is_error": True,
        "content": json.dumps({"INVALID_JSON": json.dumps(args)}),
    })
    continue
```

The result goes back to the Claude API in the user message with the turn's other tool results. Completely unparseable JSON is a separate case: it raises `ValueError` mid-stream and leaves no id, so that turn is re-issued.